Ingrid is a solutions architect whose company builds on Microsoft's platform and prefers to call Claude from there instead of from Anthropic's first-party API. She is mapping which parts of the design Anthropic's Business Associate Agreement (BAA) can cover, and she doesn't know whether the hosting choice matters.

Claude in Microsoft Foundry fits. The Claude API through Microsoft Foundry is eligible under Anthropic's BAA with the HIPAA configuration enabled, whether it is Anthropic-hosted or Microsoft-hosted. Some features, such as the Compliance API, are not available in Foundry, so Ingrid checks each feature her design depends on before committing. The eligibility is for the Claude API only. If her developers run Claude Code through Microsoft Foundry, that setup is available but not covered under the BAA.